Tokens for an MCP (Model Context Protocol) server stay out of the agent definition in Claude Managed Agents (beta). In PHP SDK 1.0.0 or later, the entry in the agent's `mcpServers` list needs only a name and a URL:

```php
use Anthropic\Beta\Agents\BetaManagedAgentsURLMCPServerParams;

$server = BetaManagedAgentsURLMCPServerParams::with(
    name: 'github',
    url: 'https://api.githubcopilot.com/mcp/',
);
```

The credential for that URL lives in a vault, the credential store of Managed Agents. It is supplied when a session starts, by passing `vaultIDs: [$vault->id]` to `$client->beta->sessions->create`.